**An authoring layer for non-developers**

Strategists, planners and creative leads needed a place to write and use Claude Cowork skills without being developers. The answer, as described in Anthropic's case study, was to store skills beside the company's existing knowledge base, meeting notes and workflows. Each skill gets packaged and pushed to GitHub for revision, but the original page stays the source of truth. The tool that does the storing and packaging is Notion, which the media agency Brainlabs chose for its org-wide skills library.